**We reuse one uploaded price list across dozens of Claude Managed Agents sessions. My lead wants a backup job in case a session overwrites it and poisons the later runs. Can an agent actually overwrite it?**

No agent can alter that upload. In Claude Managed Agents (beta), mounting a file places a read-only copy in the session's sandbox, under `/mnt/session/uploads/`. The agent is able to read the copy, but it cannot modify the original file that you uploaded through the Files API.

Each mount also creates a new `file_id` that references the instance of the file in that session, and these copies do not count against your storage limits. If a task calls for an adjusted price list, the agent writes it to a new path within the sandbox. On Amazon Bedrock, sessions get files without the Files API.